A deputy general counsel suspects that what his team approves week to week has slowly moved away from the written AI policy. Rereading every past memo to check would take days.

The `policy-monitor` agent in the `ai-governance-legal` plugin, part of Anthropic's claude-for-legal repository, watches for drift between a team's AI governance policy and its practice, and proposes updates. The command is:

```
/ai-governance-legal:policy-monitor
```

It has two modes with different requirements. The weekly sweep crawls the team's outputs for drift, so it requires an outputs folder, which is configured during setup. If he skipped that setting, the sweep will not work. Direct-query mode, used to ask about a proposed new practice, works without the folder. Policy language that the tool drafts is, like all of the plugin's output, for attorney review.